**Can the call ID tell you who answered a custom tool?**

No. Matching an ID in a Claude Managed Agents session with async tools links a result to its call, and says nothing about authorship. What you can conclude is limited: anything present before your own answer went out was written by someone else. That someone may be one of the agent's scripts, provided its calls can use a credential the API accepts for that purpose. For this reason a `user.custom_tool_result` must not be read as evidence of approval.